**Cancelling a goal in Claude Code**

*I set a condition with `/goal` and changed my mind. Am I stuck until Claude meets it, or do I have to quit the session?*

Neither. In Claude Code, a goal is a condition that Claude keeps working toward across turns, and you can remove an active one early by passing a cancel word to the same command:

```
/goal clear
```

Six words do the job: `clear`, `stop`, `off`, `reset`, `none`, and `cancel`. So `/goal stop` and `/goal cancel` remove the active goal just as `/goal clear` does. Running `/goal` alone removes nothing. With no argument, it only displays the current or most recently met goal.